**`slack_channel_id` on List Slack Channels**

`slack_channel_id` is a parameter of the Claude Tag List Slack Channels endpoint in Anthropic's beta API, `GET /v1/organizations/claude_tag/slack_channels`, which normally lists the set-up channels of one Slack workspace. Passing it as well turns the list into a lookup of one channel by its Slack identifiers. The response's `data` then holds that channel, or is empty when the channel is not set up for Claude Tag. In such a lookup, `limit` and `page` are ignored.